**Worked example: from a request for proposals to a thank-you note**

Kofi Mensah is development director at Maple Hollow After-School Project, a fictional nonprofit with a reading program. He works in Claude Cowork with the Claude for Nonprofits plugin, and a foundation has just issued a request for proposals.

*Checking fit.* Kofi wants to know whether Maple Hollow meets the requirements before he spends time applying. He runs `/funder-and-grant-research`, sharing the request for proposals and documents describing Maple Hollow. Claude gives each requirement one of three ratings: "Met", "Not met", or "Can't tell yet". One requirement lands in the third group, so Kofi shares the missing information and asks Claude to check again.

*Preparing for a call.* With a conversation on the calendar, he turns to `/donor-and-funder-relations`. He tells Claude who the call is with and what he wants from it. Claude builds a brief from Maple Hollow's records and from public sources. Kofi asks what Claude couldn't find, then tracks down those details before the call.

*Following up.* Afterward Kofi shares his call notes with the same skill. Claude writes them up and drafts the thank-you note.

*Writing the proposal.* For the application itself he uses `/grant-proposal-writing`, which handles both letters of inquiry and proposals. He provides the foundation's application guidelines, two past proposals (one or two is the suggested number), and Maple Hollow's latest outcomes report, and Claude drafts from them. Because Claude can make mistakes, Kofi checks each figure against the source that Claude cites for it.